# Objections and Replies: Why Replay Traffic When the Diff Looks Clean?

Teams moving to a Claude model with preserved thinking, such as Claude Fable 5.2, sometimes resist measuring against the Claude API. Preserved thinking invalidates a `thinking` block when the system prompt, tools or messages before it change.

**"Our diff of consecutive requests shows nothing."** A client-side diff is blind to media bytes behind a URL and to any request part missing from the capture. It can also report edits that the API accepts. Only the API's response settles whether a block failed.

**"Testing in production is risky."** That depends on the test. The beta header `thinking-binding-controls-2026-08-01` sent without `block_binding` does not enable enforcement or alter the model's input, which makes it the zero-risk way to find edits in live traffic. To learn what enforcement costs, add `prefix_mismatch_behavior: "drop_block"` under `thinking.block_binding`, and do that on a test slice.

**"The probe modifies our requests, so its result is suspect."** The probe, the migration workflow's replay tool, prints everything it alters. It caps `max_tokens`, disables `stream` unless asked, sets `tool_choice` to `none` and `temperature` to 1, and removes `top_p` and `top_k`. It also sets thinking to `adaptive` where the capture had no configuration, `enabled`, `between_tools` or `disabled`. None of this affects the verdict.

**"We switch models mid-conversation, so the object will break the route."** Under the header, `block_binding` may remain on every request if each model accepts it with the `thinking` type sent. A model lacking preserved thinking treats it as a no-op while still reporting model-check drops, meaning blocks that the current model cannot read.